**We already spent weeks making our harness append-only for prompt caching on the Claude API. Is keeping thinking valid on Sonnet 5.5 a whole second project?**

It isn't. Preserved thinking on Sonnet 5.5 and similar models requires the resent conversation to match what each `thinking` block's `signature` recorded, and that discipline is very nearly the same as the one caching asks for. A harness that is already append-only for caching pays nothing extra here. The overlap works in the other direction too: most edits that invalidate thinking also restart the prompt cache, so a team that fixes a preserved-thinking break usually sees the fix in its cache-hit numbers as well.